An app with dozens of call sites would otherwise need refusal handling repeated at each of them. The Claude SDKs avoid that by letting code wrap every request a client makes, a mechanism called middleware. Set the fallback models once when creating the client, and users receive an answer from a listed model after a refusal without the app implementing any retries. This middleware is client-side fallback, which is in beta and handles calls to the beta Messages methods.